A spreadsheet at a theater company lists every Claude credential by nickname: "subtitles," "box office," "old test." The developer who maintains it wants a column that predicts how each one behaves, and nicknames don't help.

The useful column is key type. A Developer API key, the secret sent with each Claude API request, comes in three types on Claude Platform:

* Personal key
* Service account key
* Workspace key, which is legacy

The type settles three questions: who the key acts as, where it works, and when it stops working. It is determined at creation by the **Linked account** setting in the Claude Console. Choosing yourself gives a personal key, choosing a service account gives a service account key, and **Not linked** gives a workspace key. For any new integration, the theater should use one of the first two.